A solo developer building a research assistant has reached the point where the user must sign in, and he isn't sure what to put in the link his app opens.

In Model Context Protocol (MCP) authorization over HTTP, the client needs a client ID that the authorization server accepts. It then opens a browser at the `authorization_endpoint` from that server's metadata. The request includes a PKCE `code_challenge` and the `resource` parameter (RFC 8707), set to the MCP server's URL:

```http
GET /authorize?response_type=code
    &client_id=https%3A%2F%2Fapp.example.com%2Foauth%2Fclient-metadata.json
    &redirect_uri=http%3A%2F%2F127.0.0.1%3A8090%2Fcallback
    &scope=mcp%3Atools
    &resource=https%3A%2F%2Fyour-server.com%2Fmcp
    &code_challenge=E9Melhoa2OwvFrEMTJguCHaoeK1t8URWbuGJSstw-cM
    &code_challenge_method=S256
    &state=af0ifjsldkj HTTP/1.1
Host: auth.your-server.com
```

The line breaks are only for readability. Before opening the browser, his client must record the `issuer` from the validated metadata.